Zoom's CRM-Sample repository had a file-name discrepancy in its README, according to the review in the Zoom plugin for Claude. The README referenced `.env.example`, but the file the repository actually provided was `.env.sample`. The review appears in `crm-sample-validation.md`, a reference in the plugin's phone skill, and counts this among the contradictions and drift issues it found in the sample.